**Q: Can Claude be tailored beyond how it comes? What does Anthropic's Cowork guide point to?**

Three things: plugins, skills and commands. The foreword of "Deploying Claude across your organization," Anthropic's guide to deploying Claude Cowork, says that with plugins, skills and commands, "Claude becomes even more customizable and capable." It makes this point right after introducing Claude Cowork as the 2026 product that brings Claude Code's agent capability to the desktop for analysts, lawyers, account executives, product managers, marketers and other employees who don't write code.